**I believe Calendly in Claude includes a tool for making a one-time booking link. Can you confirm, and tell me what else is there for sharing or for meeting locations?**

Confirmed. Calendly's Claude marketplace listing includes a tool named for creating a single-use scheduling link, along with a sharing tool and a meeting location tool:

```
scheduling_links-create_single_use_scheduling_link
shares-create_share
locations-list_user_meeting_locations
```

The first two are the link and sharing tools, and both carry a create action. They line up with the listing's statement that users can "share scheduling links" through simple conversations in Claude. The third, `locations-list_user_meeting_locations`, is named for listing a user's meeting locations. Each of the three has its own prefix: `scheduling_links-`, `shares-` and `locations-`.